Elena, a technical writer, pastes Claude's whole answers into her drafts. Whenever an answer includes a code sample or a quotation, Claude Code's `/copy` command stops to ask which part she wants, and she always picks everything.

The global config key `copyFullResponse` removes that step. It is a Boolean with a default of `false`, and at that value `/copy` shows a picker when the response contains code blocks or blockquotes, offering one block or the full response. At `true`, `/copy` copies the full response every time and shows no picker.

Elena saves the key in `~/.claude.json`, because Claude Code ignores it in `settings.json`:

```json
{
  "copyFullResponse": true
}
```

Someone who often grabs a single code block should leave the key at `false` to keep the picker.